**Q: We've got our own conventions for how flags look in our repo. If I ask Claude to add a LaunchDarkly flag, will it just do its own thing?**

According to the LaunchDarkly plugin's listing in the Claude marketplace, no. With the plugin's CodeControl skills, the set focused on feature flags, Claude creates flags that follow your codebase's existing patterns and wraps the new code in them. The work continues past creation: Claude also manages targeting, rules, and progressive rollouts in each environment. A request from the listing that triggers this workflow is "Create a flag for the new checkout flow and wrap the code in it."